Calls to a tool whose backend hasn't connected can occur if the tool was declared early as deferred and something in the request is able to discover it. Avoiding this on the Claude API means leaving the definition out of `tools` until the turn the tool works, then appending it with `defer_loading: true` plus a `tool_addition` block (beta `mid-conversation-tool-changes-2026-07-01`). That append is safe for preserved thinking on Opus 5.5+ and other models with the check. The rule applies whenever the request includes the tool search tool, which can find and call deferred tools.